`system`, the agent's system prompt in Claude Managed Agents (beta), influences dynamic workflows in two ways. It says when a run should start, and it shapes how the run does its work, because the agent writes the workflow from what the prompt says. Lines about reviewing items, tolerating failures, passing the date along or limiting time are added when the job calls for them, worded for the agent's domain. When the goal is improving on a run that has already happened, read its workflow before changing anything.